Users on Claude Desktop versions 4.16336.0 through 5.1231.2 could see an in-app warning from November 17, 2026, if any of three configuration keys remained set. The release of 2026-11-12, v5.11492.0, and those after it displayed no such warning, although the keys continued to appear in logs and in the diagnostic report. The keys concerned were `coworkTabEnabled`, `chatTabEnabled` and `chatAdvancedFileAnalysisEnabled`.